**Our services are in Go and Java, and I want to build a picker of plugins for Claude Tag Bundles. What should I look at?**

Two things matter. First, the Claude Tag API (beta, Claude Enterprise organizations only) keeps a Bundle's plugins in the `plugin_ids` field, whose spelling changes by SDK language:

| Language | Field |
| --- | --- |
| Go | `PluginIDs` |
| Java | `pluginIds` |
| C# | `PluginIds` |
| PHP | `pluginIDs` |

Second, the IDs to choose from come from the Plugins API, which returns your organization's plugin IDs as a paginated list, so the picker has to page through the results. One exception applies: the Plugins API is not available to organizations with HIPAA readiness enabled.